The Orion plugin for Claude lists nine tools for Orion Connect, which is Orion's portfolio accounting solution. Every one of these names begins with the prefix `orion_connect_`, which sets them apart from the plugin's tools for the Redtail CRM. The complete set of nine is:

```
orion_connect_generate_report_rb3
orion_connect_get_current_value
orion_connect_get_household_address
orion_connect_get_report_parameters
orion_connect_list_household_accounts
orion_connect_list_reports
orion_connect_lookup_account_owner
orion_connect_search_accounts
orion_connect_search_households
```